After an upgrade from Claude Sonnet 4.6 to Claude Sonnet 5.5, a crossword-hint service finds its debugging log blank. Thinking blocks still arrive from the Claude API, but they hold no text.

The cause is the default of `thinking.display`, the field that sets which text thinking blocks hold. Four models default to `"summarized"`: Claude Opus 4.6, Sonnet 4.6, Opus 4.5 and Haiku 4.5. The default is `"omitted"`, meaning empty blocks, on Claude Fable 5.2, 5.1 and 5; Mythos 5.2, 5.1, 5 and Preview; Opus 5.6, 5.5, 5, 4.8 and 4.7; Sonnet 5.6, 5.5 and 5; and Haiku 5.5.

Asking for summaries explicitly restores the log:

```json
{"thinking": {"type": "adaptive", "display": "summarized"}}
```

The value doesn't change what Claude generates or what is billed. When Claude skips thinking, there is no block at all.